Three switches, three full re-bills: every time the top-level effort was changed mid-conversation in one test, the entire prefix was charged again. The comparison group behaved differently, with zero full-prefix re-bills across nine continuations that left effort alone. These counts came from a probe made directly against the raw API, using a current top-tier Claude model.